"We want it faster, so only smaller models are worth testing," says the lead of a team whose quiz generator calls the Claude API. A colleague adds that a few previous-generation models might be worth trying too. A measured latency search, which compares many setups on the project's scored test tasks, handles both ideas differently. Within the current generation it tests models above the one in use as well as below it, because a larger model at lower effort can beat a smaller one at higher effort. It covers every current-generation model that the account can call. Older models stay out, with two exceptions: the project runs one today, or the user asks for them. The colleague's previous-generation candidates therefore enter only if the team makes that an explicit request.